Pairings for a chess club's tournaments are generated by a small script, and the club's volunteer programmer already calls `claude-haiku-4-5-20251001` for other chores. He wants Claude to open the script and fix it, but assumes that file editing demands a larger model or a separate endpoint.

Neither change is needed. The text editor tool, which lets Claude view, create and edit text files, is available on every model, and it is offered through the Messages API. With the Python SDK, he adds it to `tools`:

```python
client = anthropic.Anthropic()

response = client.messages.create(
    model="claude-haiku-4-5-20251001",
    max_tokens=1024,
    tools=[
        {
            "type": "text_editor_20250728",
            "name": "str_replace_based_edit_tool",
        }
    ],
    messages=[
        {
            "role": "user",
            "content": "There's a syntax error in pairings.py. Can you fix it?",
        }
    ],
)
```

His own code then runs the commands that Claude sends, because the tool is client-side. For `text_editor_20250728`, Claude 4.6 and earlier models add 745 input tokens.